**Q: I installed Anthropic's product-management plugin and I'm seeing placeholders I don't recognize. Also, my team doesn't use some of the tools on the included list. Where should I look?**

Both questions lead to the same file, CONNECTORS.md. The README of the product-management plugin, in Anthropic's knowledge-work-plugins repository, says, "If you see unfamiliar placeholders or need to check which tools are connected, see CONNECTORS.md."

CONNECTORS.md also lists alternative tools for each connector category. A connector category is a type of outside tool that the plugin links to, and there are seven: chat, project tracker, knowledge base, design, product analytics, user feedback, and meeting transcription. The README names the included tools, such as Slack for chat and Figma for design, and sends readers to CONNECTORS.md for other options.